The `agents` option of `query()` defines subagents in the TypeScript Claude Agent SDK. Subagents are separate agent instances that the main agent can spawn for focused subtasks. The program imports `query` from `@anthropic-ai/claude-agent-sdk` and fills `options.agents` with plain objects keyed by subagent name, such as this `"code-reviewer"` entry with `description`, `prompt`, `tools` and `model` fields.

```typescript
import { query } from "@anthropic-ai/claude-agent-sdk";

for await (const message of query({
  prompt: "Review the authentication module for security issues",
  options: {
    agents: {
      "code-reviewer": {
        description: "Expert code review specialist.",
        prompt: "You are a code review specialist.",
        tools: ["Read", "Grep", "Glob"],
        model: "sonnet"
      }
    }
  }
})) {
  if ("result" in message) console.log(message.result);
}
```